**Comparing the Todoist plugin's tools for tasks, projects, comments and sections**

The Todoist plugin in the Claude marketplace lists its operations as named tools, and many of the names pair a verb with a kind of Todoist object. The table sets four kinds of object against those verbs.

| Object | Add | Find | Update | Other |
|---|---|---|---|---|
| Tasks | `add-tasks` | `find-tasks`, `find-tasks-by-date`, `find-completed-tasks` | none listed | `complete-tasks` |
| Projects | `add-projects` | `find-projects`, `find-project-collaborators` | `update-projects` | `project-management`, `project-move` |
| Comments | `add-comments` | `find-comments` | `update-comments` | none listed |
| Sections | `add-sections` | `find-sections` | none listed | none listed |

All four objects have one `add-` tool and at least one `find-` tool. Tasks have the most finding tools, with three: a plain `find-tasks`, one named for dates and one named for completed tasks. Projects have two, the second of which is named for project collaborators.

Among the plugin's listed tools, the `update-` prefix appears only for projects and comments. Tasks have `complete-tasks` as their additional tool, and projects have two whose names start with the object, `project-management` and `project-move`.

By total, projects lead with six tools, tasks follow with five, comments have three and sections have two.